Swapping in a fresh token for a service that Claude calls from Slack takes a credential ID, a Bundle ID, and the complete set of headers, including any whose value hasn't changed. With the new key read into `secret`, the Python SDK call for a `bearer` Claude Tag Bundle credential looks like this:

```python
client.beta.organization.claude_tag.bundles.credentials.update(
    "apc_01SvpyRQK3nN6eH9uhRA7n1q",
    bundle_id="capp_011CZkZjLP1cWxj5EtMmdgbq",
    auth={
        "type": "bearer",
        "headers": [{"name": "Authorization", "value": f"Bearer {secret}"}],
    },
)
```

That `update` method belongs to the Claude Tag API, a beta available only to Claude Enterprise organizations. Review the credential's hosts and settings before sending it.